**Do structured outputs still work once our organization is on CMEK? We set `strict: true` on our tools.**

That depends on the model. In organizations that use customer-managed encryption keys (CMEK) on Claude Platform, structured outputs are turned off for Claude Fable and Claude Mythos models. Setting `strict: true` on a tool counts as structured outputs, so it is turned off with those models too.

With other models the feature isn't turned off, and the data that structured outputs store at rest is encrypted with your key. Before setting up CMEK, check whether any request pairs a Claude Fable or Claude Mythos model with structured outputs or `strict: true` tools.